For months, Hana has kept a hand-typed spreadsheet of every website rule that she adds for Claude's sessions. She would rather have her script record each new rule as it is created, so she needs the shape of the reply.

Her script calls Create Bundle Domain, a beta Claude Tag endpoint in the Claude API at `POST /v1/organizations/claude_tag/bundles/{bundle_id}/domains`. A successful call returns HTTP 200 with the new rule, an object whose `type` is `"bundle_domain"`. It has eight fields: `id`, `action`, `bundle_id`, `created_at`, `match`, `read_only`, `type`, and `updated_at`. Hana makes each one a column. Her script also handles retries: the request can be sent again after a timeout or a 5xx, and it returns 409 if the Bundle Domain was already stored.